The Rust SDK for Claude does not include a tool runner. In other Claude SDKs, the tool runner is a beta helper that runs tools when Claude calls them, handles the request/response cycle and keeps conversation state. Because Rust has no runner, it has no streaming version of one either. Rust developers use the manual loop, handling tool calls, tool results and the conversation in their own code.